**Q: Once we've pasted a bunch of oncall-kit routines into the channel, how does anyone keep track of what's running?**

Routine 4 in `templates/routines.md` of Anthropic's oncall-kit is the routine registry. You paste it once, and it asks Claude to maintain a "Standing work in this channel" canvas or pinned note. The prompt tells Claude to update the registry whenever a routine (a standing prompt in the channel) is created, edited, promoted from shadow or disabled.

Each entry lists the routine's name, schedule, one-line purpose, live/shadow status and last-changed date. The registry ends with the line "to change when/where, edit the routine here; to change how/policy, PR {{repo}}." The weekly handoff's drift check verifies that the registry still matches what is actually installed.